Getting Enterprise Frontier Safeguards (EFS) access, a beta offering on Claude Models on Google Cloud (Anthropic managed), affects what workspaces may store. Any workspace configured to retain data may keep copies of your API requests and responses, and this holds for Anthropic-managed storage as well as for your own bucket. Once a copy has been kept, a later change to workspace settings or organization settings leaves it in place.